The batch ceiling is the upper bound on what batch processing can save a Claude API workload. It equals 50% of the spend on traffic that meets two conditions: the traffic runs on the standard tier, and no one is waiting on its responses. The percentage does not apply to the whole bill. Confirm the batch discount against Anthropic's Pricing page before computing the figure, and check that the target platform supports batch processing before ranking it as a lever.